`ThinkingConfigAdaptive` restates the default mode when it is sent to Claude Opus 5 through the Claude API Java SDK. That model runs adaptive thinking, deciding for itself when and how much to reason, even if the request has no `.thinking(...)` call. Opus 4.8 and Opus 4.7 behave the opposite way: for them a missing `.thinking(...)` meant no thinking at all.

```java
// On Claude Opus 5 this line is equivalent to leaving it out
.thinking(ThinkingConfigAdaptive.builder().build())
```